Two eval harnesses may name the same thing differently: one writes `"prompt_id"` in each line of `results.jsonl`, and another writes plain `"id"`. Both files load in the hillclimb eval report tooling for Claude Platform, and so does a file using the third accepted spelling, `"case_id"`. This tolerance about how the case id is spelled is a property of the built-in adapter, `adapter.load()`, which turns a run directory into the state used for `report.html`.